**Q: Can the Claude Compliance API pull transcripts of Claude Code sessions that ran on employees' laptops?**

Yes. The Compliance API returns transcripts of Claude Code and Cowork sessions that run on your users' machines, through three local session endpoints:

```
GET /v1/compliance/apps/sessions/local
GET /v1/compliance/apps/sessions/local/{session_id}
GET /v1/compliance/apps/sessions/local/{session_id}/messages
```

The first lists sessions across your organization, the second retrieves the metadata of one session, and the third returns that session's transcript. Calls use your existing Compliance Access Key and the `read:compliance_user_data` scope. These endpoints launched on August 11, 2026, in beta for Claude Enterprise organizations, and left beta for Cowork and Claude Code sessions on August 26, 2026.